A new hire, Kwame, has learned to look for review feedback beside the changed lines. On his third pull request the check title reports issues, but nothing is pinned to the diff, and he asks a teammate where the feedback went.

She explains that Code Review, the Claude Code feature that reviews GitHub pull requests, doesn't always post a finding as an inline comment. The pull request's **Conversation** tab holds two other spots to check. One is a comment from Claude on a whole file. The other is Claude's review body, where findings can be listed under a heading called **Additional findings**.

Kwame opens **Conversation** and scans for both. If he still comes up short, the severity table in the **Claude Code Review** check and the annotations in **Files changed** are the remaining places to look.